**Labeling an MCP SDK issue whose relevance is in doubt**

Sometimes a maintainer of a Model Context Protocol (MCP) SDK reads an issue and cannot tell whether it still applies. The triage labels that MCP SDK repositories must use include a status for this case of uncertain relevance. Each issue carries just one status, chosen from five names that are identical across all the repositories, and the one meant for an issue that may or may not still matter is `needs confirmation`.